**Checking whether another model can take over a refused turn**

Claude's beta Messages API can report, for a refused turn, whether a token lets a different model take over. The request has to enable `resumption` for this report to appear, and without that the value is `null`. A refusal that carries the report has no fallback credit information: `fallback_credit_token` is `null`, and so is `fallback_has_prefill_claim`. The field to read in the refusal response is `stop_details.resumption`.